"Control" has a three-part definition in the claude-tag-plugins Individual Contributor License Agreement v2.2 from Anthropic. It means (i) the power, direct or indirect, to cause the direction or management of an entity, whether by contract or otherwise, or (ii) ownership of fifty percent (50%) or more of the outstanding shares, or (iii) beneficial ownership of the entity. The term determines which related legal entities are treated as a single Contributor.